**We're an Outlook and Teams shop with our own custom CRM stages. I assume Anthropic's Sales plugin needs a config file mapping all that before it works?**

No settings file is needed in version 2.0 of Anthropic's Sales plugin, which lives in the anthropics/knowledge-work-plugins repository. Its skills read the stages and fields defined in your CRM rather than assuming one vendor's setup, so your own stage names are what they work with.

Email and chat providers are handled evenly too: the skills work the same on Gmail or Outlook, and the same on Slack or Teams. When a skill cannot find something it needs, it asks you for it once.